Why would a platform see no approval status for a customer that applied to Anthropic for zero data retention (ZDR)? The way the platform called the Claude API can be the cause, in two forms. It may have listed its user profiles, and that call doesn't carry the status. It may instead have sent a beta named with the `user-profiles-` prefix, some of which drop the status from the response. The reliable way to read it is to retrieve the end customer's user profile by ID, without any `user-profiles-` beta.